**Q: For the `issuer` in `bootstrapOidc`, I paste the full discovery link ending in `/.well-known/openid-configuration`, correct?**

No, leave that suffix off. In Claude Desktop on 3P, the `issuer` attribute of `bootstrapOidc`, which names the identity provider for the bootstrap sign-in, takes your provider's discovery URL without `/.well-known/openid-configuration`.

Say the discovery URL is `https://idp.example.com/tenant/.well-known/openid-configuration`. You would normally enter:

```json
{ "issuer": "https://idp.example.com/tenant" }
```

The trailing slash needs a separate check. Open the discovery document and read its own `issuer` value. If that value ends with a slash, end yours with a slash as well, giving `https://idp.example.com/tenant/`. The issuer must be an HTTPS address with OIDC discovery.